Structured outputs, the Claude feature that accepts a JSON schema for JSON outputs, have stable status on seven platforms:

* Claude API
* Claude Platform on AWS
* Amazon Bedrock
* Amazon Bedrock (bedrock-runtime)
* Claude Models on Google Cloud (Anthropic managed)
* Claude Models on Google Cloud (Google managed)
* Microsoft Foundry

Some schema rules and limits differ on Claude 5.5 and earlier models.